Records exported from Anthropic's Compliance API should be saved together with four pieces of provenance metadata: the source endpoint that returned them, the query parameters used, the run timestamp, and a content hash computed for each record. Keeping these values alongside the data supports chain of custody. Note that the hash is per record rather than one value for the whole export.